Prompt caching lowers one sample agent bill from $0.58 to $0.428 USD. Uncached, 50,000 input tokens at $4/MTok come to $0.20. With 40,000 of them read from cache, the input charge is $0.04 plus $0.008, using a 0.05x multiplier. The 15,000 output tokens ($0.30 at $20/MTok) and the hour of session runtime ($0.08) stay the same in both cases. These are Anthropic's rates for a 1-hour Claude Managed Agents session on Claude Opus 5.6; the 0.05x figure doesn't hold for every model, because cache reads are priced per model.